A team lead sees a Claude Code shell command that apparently took nine minutes. He suspects the command itself was quick and that the developer had stepped away while an approval question sat on the screen.

Claude Code's beta tracing separates those two periods. A tool call is recorded as a `claude_code.tool` span, a timed record with two child spans of its own. `claude_code.tool.blocked_on_user` covers the time spent waiting on a permission decision, and `claude_code.tool.execution` covers the execution itself.

He opens the slow tool span in his tracing backend and compares the two children. A long `claude_code.tool.blocked_on_user` points to the permission wait, while a long `claude_code.tool.execution` points to the command. Getting these spans requires `CLAUDE_CODE_ENABLE_TELEMETRY=1`, `CLAUDE_CODE_ENHANCED_TELEMETRY_BETA=1`, and a destination in `OTEL_TRACES_EXPORTER`, because tracing is off by default.